Perhaps your agent has just finished one stage of work and this is the point where you want its context compacted. On the Claude SDK tool runner (the beta agentic loop helper), enable the beta `compact-2026-09-04`, not the server-side compaction beta `compact-2026-01-12`, and check model and platform support at `https://platform.claude.com/docs/en/build-with-claude/compaction-on-demand`. Then call `compact_before_next_turn()` with `anthropic` 1.7.0 or later, or `compactBeforeNextTurn()` with `@anthropic-ai/sdk` 0.127.0 or later.